**Can Claude reach any server it likes from a Slack channel?**

A security engineer at a logistics firm is reviewing a rollout of Claude in Slack. She planned to write a long list of sites to forbid and wonders where to start.

With Claude Tag, she doesn't need a blocklist. In an Anthropic-hosted environment, outbound traffic from a channel session's sandbox (the isolated compute that each Slack thread runs in) is default-deny. The exception is GitHub API requests and git operations, which go through a separate GitHub proxy. Every other request goes only to a host covered by one of three allow layers:

- a credential's allowed websites
- the allowed domains that apply to the channel
- the network access setting of the environment that the scope's sessions run on

Her review therefore consists of reading those three settings to see which hosts are open.